**Decision guide: can a defense organization use Claude on Vertex AI at IL2?**

This guide follows the terms that Anthropic published on April 2, 2025, when it announced Claude's authorizations on Google Cloud's Vertex AI. IL2 means Department of Defense (DoD) Impact Level 2.

**Who is the user?** Anthropic named both defense contractors and defense agencies as able to use Claude at IL2.

**What information is involved?** The IL2 use that Anthropic described applies when the work involves non-controlled unclassified information.

**What level is the environment?** Claude can be used within environments authorized up to IL2.

**How is Claude reached?** Federal agency employees and contractors get to Claude models on Vertex AI by way of Assured Workloads, a Google Cloud offering whose enhanced security and compliance controls are designed for government workloads.

When the user, the information and the environment all fit these terms, setup has three stages. First comes a Google Cloud environment in which Assured Workloads is configured for IL2. Next, the team accesses Claude models in the Vertex AI Model Garden. Development then begins against the Vertex AI API endpoints.

The same three stages serve an agency that needs FedRAMP High, the Federal Risk and Authorization Management Program authorization announced alongside IL2. In that case Assured Workloads is configured for FedRAMP High in the first stage.